An invalid edit under the Claude API's preserved-thinking check, such as altering `system`, `tools` or earlier messages, gets the request rejected by default wherever the check is enforced. A developer can opt into dropping the failing thinking blocks through a request field. That field and the response's list of dropped blocks both require a beta header. Dropped blocks are unbilled, yet the session may cost more if the model thinks again to rebuild them. The checked models and the outcome of a failed check change with releases.